Customers of a wedding-toast app stare at a spinner while a helper agent composes their speech. The developer turned on incremental text for the app's one open connection, yet only the lead agent's words arrive piece by piece. The helper's never do.

This is how previews are scoped in Claude Managed Agents (beta). The `event_deltas[]` parameter lets a stream preview text as the model generates it, but a connection previews only the thread it is reading. The app reads the session-level stream, `/v1/sessions/{session_id}/events/stream`, and a child thread's previews never appear there.

The speech-writing subagent works in its own session thread. To show its text as it forms, the app opens that thread's stream at `/v1/sessions/{session_id}/threads/{thread_id}/stream` and passes `event_deltas[]` on that request, since the thread stream accepts the same parameter. Watching two subagents this way takes two thread streams.